# Before and after: a manifest once the server has merged `SKILL.md`

Every upload to the Plugins API (Claude Enterprise organizations only) has one manifest at `.claude-plugin/plugin.json`. A `SKILL.md` at the top level of the upload can add to it, but only if its frontmatter declares plugin components under a manifest key such as `commands` or `mcpServers`. The plugin below meets that condition by declaring `mcpServers`.

| Value | In `plugin.json` | In the frontmatter | Resulting manifest |
| --- | --- | --- | --- |
| `mcpServers` | not set | declared | merged in |
| `version` | set | set to something else | the `plugin.json` value |
| `license` | not set | set | the frontmatter value |
| `description` | not set | 620 characters | the first 500 characters |
| `displayName` | not set | `name` of 70 characters | the first 64 characters of that `name` |
| `hooks` | not set | declared | not merged; they stay with the skill |

Three rules explain the last column. Component keys, `description`, `version` and `license` are merged, with `hooks` excluded. Long text taken from the skill file is cut to length. Wherever both files supply a value, `plugin.json` prevails, so an author who wants the exact display name or description writes it there.

None of this happens if the upload is refused. Suppose the same package also holds a large sample log of near-identical lines. With content scanning on, a version whose files together unpack to more than 50 times the size of the archive that Anthropic stores for it gets `400`, with a `message` saying that the files are too repetitive. Anthropic can change that ratio. Shortening or removing the offending file, frequently a log or a data file, resolves it.